When a Claude Desktop session behind an LLM gateway meets an unfamiliar model ID on the standard model picker entry, with no `behavesAs` set, it falls back to a 200K-token context window. That fallback is the only case that `CLAUDE_CODE_MAX_CONTEXT_TOKENS` overrides. An administrator who sets the variable and sees no change should check whether the ID is one the session recognizes, or whether the session already assumes 1M tokens, since neither situation is affected.